**Thinking titles and ZDR: eligible? Which endpoint? Any fine print?**

Yes, thinking titles are eligible for zero data retention (ZDR). The endpoint this applies to is `/v1/messages` with `display: "titles"`, meaning a Messages API request that asks for the short status lines Claude streams while it thinks. The fine print is that restrictions apply to Covered Models, so check whether your model falls in that group before you count on the eligibility.

Two related points are worth keeping straight. Titles are still a beta feature, requiring a streamed request and the `thinking-display-titles-2026-12-01` header. And ZDR eligibility doesn't extend to HIPAA: titles aren't HIPAA eligible, and a HIPAA-enabled organization gets a 400 error on any request that sends that header.